Legora's users can create custom workflows tailored to specific legal practices and client requirements, and Anthropic's customer story about the legal technology company attributes this to Claude's flexibility. The story draws a contrast with rigid AI solutions, which it says force companies into predefined patterns. Legora's platform serves law firms and in-house legal teams.